**Awaiting `messages().create()` in Rust gives me a message, so I assumed the response headers get thrown away. Is that right?**

They're available if you ask for them. Put `with_response()` on the call before `.await`, and the Anthropic Rust SDK (in beta) returns a response object that carries three things: the HTTP status through `status()`, the headers through `headers()`, and the body through `into_body()`. For a Messages call the body is the message, so you can still read its text:

```rust
let response = client.messages().create(params).with_response().await?;
println!("{} {:?}", response.status(), response.headers());
println!("{}", response.into_body().text());
```

Here the status and headers are printed first, and the body is taken out with `into_body()` afterward.